**Q: riv2025-long-horizon-coding-agent-demo: what happens after the agent pushes its CDK stack?**

It waits for the deployment. In Anthropic's archived riv2025-long-horizon-coding-agent-demo, Phase 2a ends with a push of the CDK stack and stub Lambda handlers. The agent then polls `deploy-state`, an AWS SSM parameter holding the deployment status, until `status=succeeded`. Three phases follow:

- **Phase 2b:** the agent reads `ApiUrl` from `deploy-state` and implements the full Lambda handlers.
- **Phase 3:** it creates `frontend/.env` containing `VITE_API_URL` and builds the full frontend.
- **Phase 4:** it writes and verifies tests, using Playwright for the frontend and `backend-verify.cjs` for the backend.